Zoom's Web Campaign SDK has five methods listed in the Contact Center web reference of the Zoom plugin, a partner-built Claude plugin: `open`, `close`, `show`, `hide` and `endChat`. In the lifecycle that the reference describes, calling these methods is step three. It follows loading the script with an API key and waiting for the `zoomCampaignSdk:ready` event, so the calls belong after that event.